**Code review: provisioning a Managed Agents coding assistant in Java**

The pull request creates a Claude Managed Agents agent for general coding help, to run unattended. Its description says that the event loop streaming session events will reply `allow` to any paused call. The submitted definition:

```java
var agent = client.beta().agents().create(AgentCreateParams.builder()
    .name("Coding Assistant")
    .model(BetaManagedAgentsModel.of("claude-opus-5-6"))
    .system("You are a helpful coding assistant.")
    .addTool(BetaManagedAgentsAgentToolset20260401Params.builder()
        .defaultConfig(BetaManagedAgentsAgentToolsetDefaultConfigParams.builder()
            .permissionPolicy(BetaManagedAgentsAutoPolicy.builder().build())
            .build())
        .addConfig(BetaManagedAgentsWebFetchToolConfigParams.builder().enabled(true).build())
        .addConfig(BetaManagedAgentsWebSearchToolConfigParams.builder().enabled(true).build())
        .build())
    .build());
```

**Builder structure: approved.** Name, model, system prompt and tools are all set on `AgentCreateParams` from `com.anthropic.models.beta.agents`, with `claude-opus-5-6` passed through `BetaManagedAgentsModel.of`.

**Permission policy: approved.** Placing `BetaManagedAgentsAutoPolicy` in `.permissionPolicy(...)` within `.defaultConfig(...)` makes `auto` the toolset's default. This requires Java SDK 2.63.0 or newer, so confirm the project's version.

**Web tools: change requested.** Both `web_fetch` and `web_search` are enabled, yet nothing in the ticket says that the work involves the web. These tools are turned on only for a job whose description needs them, and general-purpose coding help is not such a job. Change both values to `.enabled(false)` and tell the users how to switch them on.

**Approval handling: blocking.** The `auto` policy can pause a call until it is approved, and the proposed loop approves them all. A blanket `allow` is never acceptable. Since nobody will be monitoring these runs, the loop should answer paused calls with `deny`.